**I have a 650,000-word archive. Would that fit in 1M Claude tokens? My files only report words and characters.**

On the current Claude tokenizer it probably won't. A tokenizer is what splits text into tokens, and the current one was introduced with Claude Opus 4.7. With it, 1M tokens corresponds to roughly 555k words, or about 2.5M Unicode characters. Your archive is about 95,000 words over that word estimate.

Models that came before this tokenizer fit about 750k words in 1M tokens, so an estimate based on them would have said yes. Both conversions are approximate. If you'd rather check by character count, compare your files against the 2.5M figure for the current tokenizer.